`ClearStyles()`, `Clear()` and `Build()` finish or reset the work of `IChatMsgInfoBuilder`, the chat message builder in the Zoom Meeting SDK. `ClearStyles()` clears all styles, `Clear()` clears all properties, and `Build()` builds the `IChatMsgInfo` object that is handed to `SendChatMsgTo`. The partner-built Zoom plugin's Windows chat example notes among its common pitfalls that the builder can be reused, provided `Clear()` is called between messages.

```cpp
IChatMsgInfo* msgInfo = builder->Build();
if (msgInfo) {
    g_chatController->SendChatMsgTo(msgInfo);
}
builder->Clear();  // before composing the next message
```